Eight is the largest number of explainer agents that the Claude Security plugin's ci-review skill for Claude Code sends in one message. Each handles one finding without `older_than_the_change` and writes its output to `explanations/<id>.json`. There are no retries, and a missing explanation simply leaves the scan's own text in the review. The dispatch comes after a rendered report has been marked complete with a `CLAUDE-SECURITY-COMPLETE` file containing `complete`. The agent used is `claude-security:finding-explainer`.